Camille operates her company's own machines for running Claude Code jobs and has them treat checked-out repositories as untrusted. A product team complained that values committed in their repository's settings had stopped taking effect on those machines after an upgrade.

Her machines are self-hosted runners, started with this flag:

```
--trust-workspace false
```

Claude Code 2.1.326 (November 16, 2026) changed self-hosted runners under `--trust-workspace false` to ignore more repository settings than before. The team's values may be among those now ignored, in which case editing them in the repository will not help.

Such values belong in user settings or managed settings. Camille can ask the team which ones they depend on and set those in either place, leaving the flag as it is.